When a studio or agent has a very specific content mandate to meet, the task is to find matching material among the thousands of scripts that their teams have gathered. Searching by subgenre, setting, theme, type of character or storyline becomes possible once every uploaded script is indexed in one central database, which also removes silos between members of large teams. Jumpcut provides this capability in ScriptSense, according to Anthropic's case study.